**Q: Payday eats my whole Thursday. Can Claude look over timesheets before I run payroll?**

Yes. The Small Business plugin for Claude includes a skill, meaning a set of instructions for one specific task, called `payroll-prep`. It checks your timesheets, flags anything that looks off, and gets payroll ready, and you are the one who submits it. Its default tools are Gusto, Intuit QuickBooks, MYOB, NetSuite, Notion, Xero and Zoho Books.

The plugin needs a Pro, Max, Ultra, Team, or Enterprise plan. Once it is added, type `/` in the chat bar and choose the skill, or describe the job in plain English and Claude picks the skill that fits.